# Worked example: validating a custom `SessionStore` for the Claude Agent SDK (TypeScript)

A developer has written `MyStore`, a `SessionStore` that holds Claude Agent SDK session transcripts in a backend of her own. She wants evidence that it honors the protocol's behavioral contracts. The repository anthropics/claude-agent-sdk-typescript offers a harness for this at `examples/session-stores/shared/conformance.ts`: a suite of 14 contracts that the reference S3, Redis and Postgres adapters all pass. She vendors the file next to her test.

```typescript
import { describe, test } from 'vitest'
import { foldSessionSummary } from '@anthropic-ai/claude-agent-sdk'
import { runSessionStoreConformance } from './conformance.ts'

describe('MyStore', () => {
  runSessionStoreConformance(async () => new MyStore(/* fresh isolated state */), {
    test,
    foldSessionSummary, // only needed if MyStore implements listSessionSummaries
  })
})
```

The first argument is a factory, and every call to it must yield a fresh, isolated store. A unique table name, key prefix or bucket prefix per call achieves that. The second argument carries the runner's `test` function. She uses Vitest, and bun:test, Jest or node:test would work the same way. `MyStore` implements the optional `listSessionSummaries` method, so she also passes `foldSessionSummary`, which comes from the SDK package and not from the harness.

Two limits apply when she reads a green result. First, a check for an optional method that the adapter lacks passes without testing anything. The three reference adapters are in that position for `listSessionSummaries`, which none of them implements. Second, the suite establishes correctness and does not establish resilience, so her next task is a load test at the throughput she expects.